An on-call engineer is paged because a Zoom chat integration is answering "not found". She did not build it and needs a quick way to turn the pattern of failures into a place to look.

The fast decision tree in the Team Chat runbook of the partner-built Zoom plugin (anthropics/knowledge-work-plugins) has two branches for 404 responses:

- **404 on bot token:** check the token URL (`/oauth/token`), then the proxy path.
- **All channel APIs 404:** a route mismatch between an old UI and new backend routes.

She first works out which requests fail. If it is the bot token request, she follows the stated order, examining the token URL before the proxy path. If every channel API call returns 404, she compares the routes that the UI calls with the routes that the backend now serves.